**Retrieve a Memory (Amazon Bedrock beta API)**

Retrieve a Memory, part of the Memories (Amazon Bedrock) beta API, fetches a single memory from a memory store. The operation uses the GET method, and its path carries two placeholders: `{memory_store_id}` for the store and `{memory_id}` for the individual memory within it.

```
GET /anthropic/v1/memory_stores/{memory_store_id}/memories/{memory_id}
```